`display_name`, `allowed_hosts` and `auth` are the required fields when adding a Bundle credential through the Claude Tag API (beta, Claude Enterprise organizations only). `display_name` is a string. `allowed_hosts` is a list of strings naming the hosts that get the credential. `auth` is an object with the secret and settings for one credential type. A fourth field, `path_prefixes`, is an optional list of strings that sets which paths get the credential, and it defaults to every path.